**Q: Our service pins the Anthropic Python SDK at 0.91.0, and I can't find anything for Claude Managed Agents or the advisor tool. Am I looking in the wrong place?**

No, your pinned version is older than both features. The Anthropic Python SDK (anthropics/anthropic-sdk-python) added support for Claude Managed Agents in version 0.92.0, released on 2026-04-08. The advisor tool followed a day later, on 2026-04-09, when version 0.93.0 added it as a beta.

Moving from 0.91.0 to 0.92.0 gets you the first Managed Agents support but not the advisor tool. If you want both, 0.93.0 is the earliest release that has them. The advisor tool was labeled beta in that release.